**Two assignments to verify when the Claude Office add-in won't sign in**

Membership in the group assigned to the add-in is one thing to verify with your IT team. Assignment to the add-in's enterprise application in Microsoft Entra ID is the other, and it applies only where your organization requires it. These are the checks for a user of Claude for Microsoft 365 who gets an error at sign-in while connecting to Amazon Bedrock, Google Cloud Vertex AI, or Microsoft Foundry over a direct connection.